Luis is the only programmer at a landscape architecture firm, where he keeps an internal estimating tool running. Nobody else can read his changes, and he worries that a finished feature may have drifted from what he planned or broken the conventions used elsewhere in the code.

Superpowers, a plugin for Claude Code listed in the Claude marketplace, includes a code-reviewer agent that evaluates implementations. It measures them against three things: plans, coding standards and architectural principles. These map onto Luis's worries. Whether the feature matches his intent is a question about the plan, whether it follows conventions is a question about coding standards, and whether it fits the design of the tool is a question about architectural principles.